The nightly token refresh job of a real-estate listing writer suddenly fails for all customers. Most failures read `unauthorized_client`, and a few read `invalid_grant`. Earlier that day, an admin swapped the account that the back end runs as.

The product bills through Linked billing, the Claude API beta in which customers pay for Claude usage through their own Claude organization. The swapped account is the OAuth app's operator service account, the non-human account that bills linked customers. Once it is changed or archived, `auth.claude.com` refuses every refresh of a working token with `unauthorized_client`.

Tokens that were already revoked or had expired behave differently:

| What happened to the account | Error for a revoked or expired token |
| --- | --- |
| Changed | `invalid_grant` |
| Archived | `invalid_grant` or `unauthorized_client` |

After an archive, then, `unauthorized_client` doesn't prove that the token had been working.